**Worked example: checking for Smart Summary in an iOS meeting app**

Suppose an iOS app embeds Zoom meetings with the Zoom Meeting SDK and needs to know whether AI Companion can summarize the current meeting. The AI Companion reference in the partner-built Zoom plugin for Claude (Anthropic's knowledge-work-plugins repository) supplies the pieces.

The first task is picking the feature. The Meeting SDK names three by constant: `QUERY` is for asking AI Companion questions during the meeting, `SMART_RECORDING` highlights key moments in a recording, and `SMART_SUMMARY` auto-generates a meeting summary. This app needs the last one, which the Swift example writes as `.smartSummary`.

Next, the app imports `MobileRTC`, gets the meeting service and asks it for the controller, returning early if either is missing. It then checks overall status, lists the features after casting them to `[MobileRTCAICompanionFeature]`, and tests for the summary.

```swift
import MobileRTC

guard let meetingService = MobileRTC.shared().getMeetingService(),
      let aiController = meetingService.getInMeetingAICompanionController() else {
    return
}

let isEnabled = aiController.isAICompanionEnabled()

if let features = aiController.getAvailableFeatures() as? [MobileRTCAICompanionFeature] {
    for feature in features {
        print("Feature: \(feature.rawValue)")
    }
}

let hasSummary = aiController.isFeatureAvailable(.smartSummary)
```

Those values can change, so the app also receives events. A class implementing `MobileRTCMeetingServiceDelegate` gets the active state through `onAICompanionActiveChanged(_ isActive: Bool)`, and it refreshes the available features in `onAICompanionFeaturesChanged()`.

```swift
class MeetingDelegate: NSObject, MobileRTCMeetingServiceDelegate {
    func onAICompanionActiveChanged(_ isActive: Bool) {
        print("AI Companion active: \(isActive)")
    }

    func onAICompanionFeaturesChanged() {
        // Refresh available features
    }
}
```